**How to turn on mid-conversation tool changes with the Claude API**

Anthropic offers a beta that lets an API developer add tools to a Claude conversation, or remove them, between turns while the prompt cache is preserved. A tool here is a capability that the request makes available for Claude to call, and the prompt cache is the mechanism that reuses repeated prompt content to save cost. The Claude changelog introduced the beta on July 24, 2026.

**Step 1. Check the model.** When the beta was announced, Anthropic listed it for Claude Fable 5, Claude Mythos 5, Claude Opus 5, and Claude Opus 4.8. Confirm that the conversation runs on one of these four models.

**Step 2. Send the header.** Anthropic's instruction is to send the following header with your requests:

```
mid-conversation-tool-changes-2026-07-01
```

Copy the name exactly. The date at the end of it is 2026-07-01, which is different from the July 24 date of the changelog entry, so a header built from the announcement date would not match the one Anthropic specified.

**Step 3. Change the tool list between turns.** With a listed model and the header in place, the set of tools can differ from one turn to the next. Add a tool on a later turn, or drop one that the conversation has finished with. According to Anthropic, the prompt cache is not lost in either case.